A farm-equipment rental marketplace reaches Claude through Microsoft Foundry. Its developer wants availability checks to run automatically whenever Claude requests them, and also hopes to try the same tools in a Managed Agents session.

The first goal fits the SDK tool runner, a helper that runs tools when Claude calls them and manages the conversation state. On Microsoft Foundry it is supported in beta with the Messages API, for all models. The same terms apply on Amazon Bedrock, Amazon Bedrock (bedrock-runtime), Claude Models on Google Cloud (Anthropic managed) and Claude Models on Google Cloud (Google managed).

The second goal needs another platform. Tool runner support with Managed Agents is listed only for the Claude API and Claude Platform on AWS, where it is also beta. On Foundry, the developer should build the rental assistant on the Messages API.